Six capabilities make up Anthropic's summary of what Claude Cowork can do. Local file access and real deliverables concern the files that Cowork reads, writes and produces. Sub-agents and long-running work concern how large or lengthy tasks get carried out. Scheduled tasks and Projects concern rerunning saved tasks and keeping related ones together. These six form the "Key capabilities" list in the Claude Cowork product guide.